A smart TV, kiosk or IoT device without a browser can still obtain a Zoom user's authorization by splitting the work: it asks Zoom for a device code, shows the user a user code together with the verification URL, and then polls the token endpoint while the user approves access on another device. This request, display and poll sequence is how the OAuth flows guide in the Zoom plugin (partner-built, in anthropics/knowledge-work-plugins) implements Zoom's Device Authorization Flow.